**I pushed a fix to a plugin that has its own git repo. Our marketplace just points to it. Nobody on Claude Desktop on 3P has the fix yet. What did I miss?**

You missed nothing in the push, and this is expected behavior. When a plugin listed in your marketplace lives in a separate repository, a change pushed there doesn't reach devices on its own. Devices get it after one of three things happens:

- The marketplace itself changes.
- A user refreshes the marketplace.
- A user updates the plugin.

To roll the fix out from the admin side, make a change to the marketplace. Someone who needs it sooner can refresh the marketplace or update the plugin on their device.